**Q: Our Bedrock guardrail has a word filter, and we apply it through the Claude apps gateway. When Claude Code reads a file or fetches a web page containing one of those words, will the filter catch it?**

Don't count on it. File contents and web pages arrive as tool results, the parts of a request that hold what Claude's tools return. An Amazon Bedrock guardrail applied through the Claude apps gateway can't be relied on to evaluate them.

In Anthropic's testing, a word filter didn't evaluate tool results with or without input tags. Setting `input_tagging`, the key in the upstream's `guardrail` block that makes the gateway tag message text (Claude Code v2.1.316 or later on the gateway server), therefore shouldn't be treated as a fix.